What an administrator configures in the admin console is not always what a Claude organization ends up enforcing, because policies are applied on top of the configuration. To read the result after every policy is applied, call the Compliance API's "Get effective organization settings" endpoint, `GET /v1/compliance/organizations/{organization_id}/settings`. It describes what is in force for the organization right now. Any limit that a member's role imposes is absent from those values.